Where does the Claude SDK cache a profile's access token? The `access_token` and its `expires_at` value go into a per-profile JSON file, next to a `version` field and, in the case of interactive sign-in, a `refresh_token`. These contents are secret, and file mode `0600` is what the SDK applies on writing. Inside the SDK's configuration directory, this credentials file has the path `credentials/<profile>.json`.